**Is there a path setting for the folder the agents work in? I can't find a flag in the orchestration mode script.**

The Python version of Anthropic's orchestration mode example for the Claude API takes the folder from wherever you launch it. In a normal run it sets `WORK_DIR = os.getcwd()` and executes bash commands there, so you change into the project directory and start the script from it. Those commands are not sandboxed.

One environment variable changes this. When `DOC_TEST_MODE` is set for the automated docs harness, the example builds a throwaway directory, writes a small `sample.py` fixture into it, and deletes it on exit:

```python
WORK_DIR = tempfile.mkdtemp(prefix="orchestration-")
atexit.register(shutil.rmtree, WORK_DIR, ignore_errors=True)
```

Leave `DOC_TEST_MODE` unset when you run the example yourself.